**Decision guide: choosing the date of a TRES Finance balance report**

Balance exports in the tres-report-create skill (from the TRES Finance plugin for Claude Code) are triggered through the `organizationBalance` GraphQL query. Two optional arguments decide which moment the balances describe.

*Current balances.* Leave out both `balanceDate` and `commitId`.

*Balances as of a past date.* Pass `balanceDate: DateTime`, which reconstructs balances at that date. This is the Time Capsule path. A request that combines the `RAW_BALANCES` export format with `balanceDate` is promoted to `HISTORICAL_BALANCE`.

*Balances from a particular commit snapshot.* Pass `commitId: UUID`, which pulls from that specific snapshot.

*The archive report.* `ARCHIVED_BALANCES` also runs through `organizationBalance`, but it depends on a commit snapshot that already exists for the target date. When there is none, the report stays pending. For that reason the skill prefers `HISTORICAL_BALANCE` whenever the date is arbitrary.

*A report that never finishes.* According to the skill, a report that remains `IN_PROGRESS` indefinitely points to a missing data prerequisite, and an absent commit snapshot is its example. Claude's job at that point is to tell the user what is missing and suggest an alternative report.

Consider a user who asks for archived balances on a date that has no snapshot. The export would stay pending, so Claude explains that the snapshot is missing and can offer `HISTORICAL_BALANCE` for the same date.